**No manual paging for Bundle attachments in Python**

A Bundle's attachments come back as a paginated list, yet a Python script using the Claude Tag API (beta, Claude Enterprise organizations only) needs no paging code. Iterating over the result fetches further pages automatically:

```python
targets = client.beta.organization.claude_tag.bundles.targets.list(
    "capp_011CZkZjLP1cWxj5EtMmdgbq"
)
for target in targets:
    print(target.type)
```

Even a complete loop gives a partial picture, because some of Claude's access isn't shown as a target. The call is `bundles.targets.list` on an `anthropic.Anthropic()` client, with the Bundle's ID as its argument.